In a Claude API conversation using context editing (beta), Claude may see placeholder text where the output of an early tool call used to be. The placeholder signals that the original result was removed. It is inserted by the API, which automatically starts with the oldest tool results and proceeds chronologically. The strategy responsible for this behavior is tool result clearing, identified by the type `clear_tool_uses_20250919`.